**Approval-request tools don't block other work**

A custom tool whose job is to ask a person for approval leaves the rest of the agent's work running in Claude Managed Agents sessions with async tools (beta, header `managed-agents-2026-04-01`), where tools are called from scripts. The approval has to sit on the action instead. There are two ways to do that: set `always_ask` on the tool that performs the action, or verify the approval inside your own code that performs it.